Before lunch, Mei hand-typed a JSON file and a skill header for her first Claude Code plugin. Her plan for catching typos is to start a session, see whether anything breaks, and guess at the reason.

Claude Code has a command that checks first. It examines the plugin's manifest (`plugin.json`) and the skill's frontmatter before anything is run:

```bash
claude plugin validate ./my-first-plugin
```

The argument is the path to her plugin directory. On success, the output shows the manifest path that was checked, along with `✔ Validation passed`. Otherwise it prints `✘ Validation failed` and lists the errors. In that case Mei fixes what is listed and runs the same command again. Once it passes, she can move on to starting a session with the plugin.